A construction-bidding tool keeps its own database table of which blueprints and quotes are attached to each agent run. After a crash, the table no longer matches reality, and the developer needs an accurate view of what is attached.

Claude Managed Agents (beta) can report this directly. The items attached to a session are its resources, and `GET /v1/sessions/{session_id}/resources` lists all of them. In Python:

```python
listed = client.beta.sessions.resources.list(session.id)
for entry in listed.data:
    print(entry.id, entry.type)
```

Every entry in `data` carries an `id`, the resource ID, and a `type`, the kind of resource. The CLI equivalent is `ant beta:sessions:resources list`. The listed IDs are the ones that delete calls accept, so the developer can also use the list to recover any resource IDs lost in the crash.